**Telling projected years apart on a stacked bar chart**

A reader of the revenue-by-geography bar chart in Anthropic's initiating-coverage skill can identify projected years from the axis alone, because their labels end in "E". The example runs from 2025E to 2029E after five unmarked years, 2020 to 2024. All ten labels are angled with `rotation=45, ha='right'`. In Task 4 of the skill (equity-research plugin, `anthropics/financial-services` repository), these strings are held in a list named `years_labels` and applied to the axis in one call:

```python
ax.set_xticklabels(years_labels, rotation=45, ha='right')
```